**Code review: exit logic in a Go event loop for Claude Managed Agents**

The submitted loop reads a session's event stream with the beta Managed Agents API of the Anthropic Go SDK.

```go
for stream.Next() {
    switch stream.Current().AsAny().(type) {
    case anthropic.BetaManagedAgentsSessionStatusIdleEvent:
        break
    case anthropic.BetaManagedAgentsSessionErrorEvent:
        return
    }
}
```

**Unlabeled break.** In Go, a bare `break` inside a `switch` leaves only the switch, so this loop carries on reading. Put a label such as `events:` on the `for` statement and write `break events`.

**Idle treated as done.** Once the label is fixed, this case would quit on any idle event. An idle event whose stop reason is `requires_action` means that the session is waiting on the client, so the break needs a condition.

**Return on error.** A session error event is no reason to leave, since work can stay open after it. Print `event.Error.Message` and continue.

**Missing case.** `BetaManagedAgentsSessionStatusTerminatedEvent` should end the loop and is unhandled.

**Missing check.** Failures of the stream itself are read from `stream.Err()` after the loop.

The revised exit logic, with message output and tool confirmations left out for brevity:

```go
events:
for stream.Next() {
    current := stream.Current()
    switch event := current.AsAny().(type) {
    case anthropic.BetaManagedAgentsSessionStatusIdleEvent:
        if event.StopReason.Type != "requires_action" {
            break events
        }
    case anthropic.BetaManagedAgentsSessionErrorEvent:
        fmt.Printf("\n[Error: %s]\n", event.Error.Message)
    case anthropic.BetaManagedAgentsSessionStatusTerminatedEvent:
        break events
    }
}
if err := stream.Err(); err != nil {
    panic(err)
}
```